A toxicology flash-card generator got a refusal even with backup models configured, and the refusal carried a fallback credit token. The developer attached that token to a retry built from the same template, and the Claude API didn't accept the combination.

Server-side fallback (beta) and fallback credit overlap in one direction only. Both `server-side-fallback-2026-07-01` and `server-side-fallback-2026-06-01` are also fallback credit betas, so a refusal on a request with `fallbacks` has the token fields and can return a token. Seeing one there is expected.

Sending is where they separate: a fallback credit token isn't accepted in a request that also has `fallbacks`. The developer's retry template needs two variants. A request that sends the token leaves the `fallbacks` field out, and a request with `fallbacks` sends no token.